Kofi wants finished subagents in Claude Code to stay finished once a review phase ends, but Claude sometimes wakes one up by messaging it. On Claude Code v2.1.299 or later, a mod's `agent.spawn` hook sees these resumed runs, marked by `e.resume`, and can refuse them:

```js
if (e.resume) {
  return { deny: 'review phase is closed' };
}
```

The run doesn't start, and the subagent stays as it was. When a `SendMessage` call asked for the run, Claude reads `a plugin declined the resume:` followed by Kofi's reason as the result of that call, so he writes a reason that makes sense to Claude.

Kofi also considered letting the resume proceed on a different model. That has no effect: for a resumed run, Claude Code ignores changes in the event passed to `next`, including a different `model`.